Before his team adds anything new to Claude, an operations manager at a consulting firm likes to know how much it brings along and what kinds of work it covers. A colleague has suggested Mantic, the forecasting plugin whose tagline is "Explore judgemental forecasts", so he checks its page in the Claude marketplace.

That page names 24 tools, which fall into five areas. Nine concern forecasts, such as `get_forecast` and `inspect_forecast`. Six deal with drafts of forecasting questions, among them `draft_questions`. Four handle scenarios, including `propose_scenarios`. The remaining five cover dashboards and search, for example `list_dashboards` and `search`.

With that breakdown he can tell his colleague that Mantic's tools reach beyond reading forecasts. The list also includes `create_question_from_draft` and `add_question_to_dashboard`.